# Design note: the rollout message for console-managed Claude Code

An administrator who manages Claude Code in the terminal and in VS Code from the Enterprise Admin Console sends each developer a sign-in message. It has two jobs.

**Getting the developer connected.** The message names the organization to select in the browser and lists the sign-in steps. It explains how to get provider credentials, or how to sign in to the gateway, Amazon Bedrock proxy, Google Cloud, or Microsoft Foundry. Where managed settings used to set a proxy or a certificate, it explains how to set one.

**Saying what the sign-in changes.** The message makes three disclosures.

*Scope.* Every Claude Code session on the signed-in computer uses the organization's provider and settings, in any project, in the terminal and in VS Code. Remote Control, cloud sessions, voice mode, and connectors from the developer's claude.ai account aren't available.

*Telemetry, if an OpenTelemetry collector is set.* Claude Code sends the collector session telemetry, with content that depends on the organization's choices:

| Condition | Included |
|---|---|
| Collector is set | Computer user name, usage figures such as token counts |
| End-user attribution is on | Sign-in name or email |
| Computer names are collected | Computer's name and ID |
| Content is captured | Prompts, Claude's responses, tool inputs and outputs |

Developers can check the destination and the content in the Telemetry row of `/status` in Claude Code.

*Download records, if usage analytics is on.* Claude Code downloads the console settings at sign-in, at each start, and every hour while a session is open. Anthropic records these downloads with the developer's Claude account ID, the time, and the Claude Code version. Administrators can see the records next to the developer's name and email.